**Q: `onZoomIdentityExpired` vs `onZoomAuthIdentityExpired` in the Zoom Meeting SDK. The names are nearly identical, so what's the difference?**

One reports an expiry that has happened and the other warns of one that is coming. Both belong to the `IAuthServiceEvent` interface and take no parameters. As described in the Windows Meeting SDK guide of the partner-built Zoom plugin in Anthropic's `knowledge-work-plugins` repository, `onZoomIdentityExpired()` signals that the Zoom identity has expired and the token needs regenerating. `onZoomAuthIdentityExpired()` warns that the Zoom auth identity is expiring soon, as a 10-minute warning.

```cpp
// Method 4: Zoom identity expired (need to regenerate token)
void onZoomIdentityExpired() override;

// Method 5: Zoom auth identity expiring soon (10 minutes warning)
void onZoomAuthIdentityExpired() override;
```